Before rolling out organization sign-in, Aaron, a security engineer at a robotics startup, plans to copy every block list from the laptops into the admin console, worried that signing in would erase them.

The copying is unnecessary for these lists. While a developer is signed in, the following settings from a computer's Claude Code managed settings apply together with the Enterprise Admin Console settings:

- `permissions.allow`, `permissions.deny`, and `permissions.ask`
- `deniedModels`
- `deniedMcpServers` and `disabledMcpjsonServers`
- `sandbox.network.deniedDomains`
- `sandbox.filesystem.denyRead` and `sandbox.filesystem.denyWrite`
- blocked marketplaces
- Auto mode's deny rules

Aaron should notice that `permissions.allow` is on the list, so the laptops' allow rules stay in force alongside his blocks. The exception is Claude Code before 2.1.337, where the computer's `permissions.allow` stops applying when a developer signs in.